Two settings cost the same $4.82 USD per task when Anthropic priced Claude models over one shared list of 46 research tasks: Claude Fable 5.1 at `medium` effort and pre-release Claude Fable 5.2 at `high`. The remaining costs on that list were $1.13 USD (Claude Sonnet 5.5), $1.49 USD (Fable 5.2 at `low`), $1.69 USD (Claude Opus 5.5), $2.16 USD (Fable 5.2 at `medium`), $3.85 USD (Fable 5.1 at `low`), and $6.18 USD (Fable 5.1 at `high`). The 46 are the DeepResearch Bench II tasks that Fable 5.2 ran.